A coding agent that reads files one call at a time can be told, round after round, to batch the reads that don't depend on each other. After delivering each round's `tool_result` message, the application adds `{"role": "system", "clear_at": "next_user_message", "content": "Request independent reads in one turn."}` to `messages`. One caution applies to Claude Sonnet 5.5, which might ignore a reminder that follows every tool result and should get them at a lower frequency. This pattern relies on turn-scoped system messages, in beta on the Claude Messages API with the `mid-conversation-system-clear-at-2026-08-21` header.